**What "multicomputer environment" means for Claude tools**

"Multicomputer environment" describes a Claude API setup that offers the code execution tool together with a client-provided tool that also runs code, such as a Bash tool or custom REPL. One computer is Anthropic's sandboxed container. The other is an environment under the developer's control. A supported model such as `claude-opus-5-6` can sometimes choose the wrong tool or act as if state were shared, so the system prompt should spell out the difference.